**Q: Can I split Claude Desktop settings up, with `disableConnectorSignInInApp` in the MDM profile and `disableAutoUpdates` coming from our bootstrap server?**

That split won't take effect. If your MDM (mobile device management) profile holds only app-behavior keys like `disableConnectorSignInInApp`, a value for another such key that comes from a user or a bootstrap server is ignored. In your setup, the bootstrap server's `disableAutoUpdates` value would be dropped. Put all the keys you use in the profile itself.

For reference, `disableConnectorSignInInApp` sends connector sign-ins started in Claude Desktop to the browser when true and requires version 2.26454.0 or later, while `disableAutoUpdates` disables automatic updates. Both are system policies for Team and Enterprise administrators. If your policy template doesn't list `disableConnectorSignInInApp`, add it by hand.